Descriptions, names and tool count are the three levers for presenting tools well to Claude in the Claude API.

- **Descriptions** should be detailed, since Claude relies on them heavily to understand when and how to use a tool.
- **Names** should be specific: `get_current_weather` is better than `weather`.
- **Tool count** should be limited and the set focused, because too many tools can confuse the model.

All three are choices that the developer makes while writing the tool definitions.